**Q: I'm new to the EU AI Act. For a high-risk system, what do "risk management" and "data governance" actually ask for?**

The EU AI Act classifies certain life sciences AI systems as "high-risk," and Anthropic's Enterprise AI Transformation Guide for Life Sciences summarizes what follows for organizations operating in Europe or serving European patients. On risk management, the guide describes systems with documented assessments and documented mitigations, kept up across the system lifecycle rather than done at a single point. On data governance, it says training and reference data must stay relevant, representative and free from bias. These are two of the five requirement areas the guide lists for high-risk systems.